At a furniture retailer, three groups use Anthropic's commercial products. Engineers work in Claude Code, the marketing staff chat in the Claude apps, and a product-description generator calls the Claude API. Kenji, the administrator, is open to sharing the engineers' coding sessions with Anthropic and wants to know whether the other two kinds of usage would be swept in as well.

They would not. Under the Development Partner Program, Anthropic's optional arrangement for sharing Claude Code sessions to improve its services and train models, only Claude Code input and output tokens from the first-party Claude API are provided to Anthropic. For commercial products, the sharing does not extend to the Claude apps or to API calls unrelated to Claude Code. The marketers' chats and the generator's requests stay outside the program.